**Q: We turned on the banner that invites people to bring their web chats into Claude Desktop, but nobody sees it. What's going on?**

The setting is **Show the Claude for Government Web import banner**, under Appearance on the Claude for Government **Config** page, and it is off by default. It shows a banner on Claude Desktop's home screen inviting members to import their conversations and projects from Claude for Government Web.

Two conditions could be hiding it. The setting applies to Claude Desktop 2.9939.2 or later, and earlier versions ignore it. Members also see the banner only in organizations where Anthropic has enabled the import.